**If I switch to my own project in the Long-Horizon Coding Agent Demo, the shared system prompt still gets loaded, right?**

Yes. In Anthropic's archived Long-Horizon Coding Agent Demo, `prompts/system_prompt.txt` and `prompts/DEBUGGING_GUIDE.md` are shared prompts that are always loaded, whatever project you pick. The `PROJECT_NAME` variable selects the project-specific files on top of those. From `prompts/{PROJECT_NAME}/`, the file `BUILD_PLAN.md` becomes the build plan, `EXAMPLE_TEST.txt` supplies test guidance, and `DEBUGGING_GUIDE.md` supplies debugging context. Two files share the name `DEBUGGING_GUIDE.md`: the one directly in `prompts/` is the shared guide for all projects, while the one inside your project's directory is optional and specific to that project.